Defense.com Threat Analysis is a plugin listed in the Claude marketplace. It connects Claude to a user's Defense.com portal, so that the portal's security data can be viewed and queried from within Claude. Three things are covered by those queries: open threats, security issues, and remediation status, meaning how far the work of fixing an issue has progressed. The marketplace page for the plugin offers an "Add to Claude" link.